**How the Claude Console Is Laid Out After Its Navigation Change**

Anthropic's changelog entry "Claude Console gets new navigation", filed under the API account type, describes a reorganized way of moving around the Claude Console. The change affects two parts of the screen: the sidebar and a new bar across the top.

*The sidebar.* Before the change, Console pages appeared in one long scrolling list. They are now grouped into sidebar sections, and Anthropic names Messages and Agents as examples. A section is a group of pages with its own short menu, so opening one displays that section's menu rather than a list of every page in the Console. The screenshot that accompanies the changelog entry shows the new sidebar with the Messages panel open and Playground selected. Some sections also come with a new overview page, although not all of them have one.

*The top bar.* Three items are placed in the new top bar: search, docs and the credit balance.

The result is a division of labor between the two areas. A user looking for a particular Console page starts from a sidebar section and picks the page from its short menu. A user who wants to run a search, open the documentation or check remaining credits looks to the top bar.